Priya runs a landscaping company whose bookkeeping is halfway through a move from one accounting package to another, and both are connected to Claude. She wants to chase the clients who haven't paid and wonders which set of books will be used.

The invoice-chase skill in Anthropic's Small Business plugin, kept in the anthropics/knowledge-work-plugins GitHub repository, can draw accounts-receivable (AR) data, meaning the money customers owe, from MYOB, NetSuite, QuickBooks, Xero, Zoho Books, PayPal, Stripe and Airwallex. It treats ledgers as peers, with no preferred brand. When a single ledger is connected, that ledger is the AR source. When two are connected, as in Priya's case, the skill tells Claude to ask her which one holds the invoices and to name it.